**Can you write the start of Claude's answer and still get reasoning?**

No Claude model allows both. On Claude Haiku 4.5 or Claude Opus 4.5, a request whose last message has the `assistant` role is served, but thinking is switched off for it. On Claude Sonnet 4.6, Opus 4.6, any later model or Claude Mythos Preview, the Claude API rejects that final message. The technique is called prefill, and it has to be removed from any request that should include thinking.